**Q: We have ten Claude API telemetry destinations, but four are switched off. I assumed those don't count, so can I add more? And do I have to turn a new one on?**

Disabled destinations do count. An organization can have at most 10 telemetry destinations (the OpenTelemetry endpoints that receive your workspaces' spans), and that total includes the ones in state `disabled`. With six enabled and four disabled, you are already at the limit, and disabling another one frees no room.

As for activation, there is no separate step. A destination created with the beta endpoint `POST /v1/organizations/telemetry_destinations` starts in state `enabled`, which is the state in which it receives the spans of the workspaces that it covers. Have your collector ready before you create the destination.